# Project log: summarizing a museum's loan correspondence with the Claude API

**Day 1.** The collection holds thousands of letters in French, Dutch, Italian and German, and the curators want an English summary of each by the end of the month. Multilingual support on Claude Platform means Claude works in many languages, with strong performance relative to English, so I plan to send the letters as written.

**Day 2.** Nobody is waiting on an individual summary. That points to batch processing, which handles many Messages API requests asynchronously in one batch at half the standard price.

**Day 3.** Some correspondence files are very long, and I did not want limits typed into the script. The Models API returns `max_input_tokens`, `max_tokens` and a `capabilities` object for every available model. This Python helper takes one model's entry as a dictionary:

```python
def limits(model_info):
    return {
        "input": model_info["max_input_tokens"],
        "output": model_info["max_tokens"],
        "supports": model_info["capabilities"],
    }
```

The script now learns token limits and supported capabilities when it runs.

**Day 4.** Curators also want to ask follow-up questions about particular files over several weeks. The Files API fits: a file is uploaded once, and later requests refer to it by `file_id`. The same API downloads files that skills or the code execution tool create, which may be useful if we generate indexes later.

**Day 5.** A curator asked how she would check a statement such as "the painting was returned in spring." The Citations feature answers this. Claude's answers about our documents cite the exact passages that support each claim, so she can go straight to the sentence in the letter.